**Stale at once or fresh for a while: MCP prompt list freshness**

A Model Context Protocol (MCP) server on specification 2026-07-28 can mark its `prompts/list` result as stale from the moment it arrives, or as fresh for a set period. To get immediate staleness, the server sends 0: the response SHOULD then be treated as already stale, and the client MAY request it again on each use. To get a freshness window, the server sends a positive number of milliseconds, during which the client SHOULD regard the result as fresh after receipt. Both values are carried by `ttlMs`.

```json
"ttlMs": 0
```